**Three choices on the key-creation form**

A developer on a bird-sighting journal has a display bug that she wants to step through in her browser's debugger, with the page calling Claude directly on her own computer. She is about to create a fresh credential and wonders how to fill in its settings.

For browser development or debugging on a personal machine with the Anthropic TypeScript SDK, the credential to use is a Developer API key. She scopes it to one workspace, picks a workspace that contains no production data, and sets a short key expiration while creating the key. These limits matter because a credential in webpage code can be copied by whoever opens the page and used for all that it permits. She also sets the `dangerouslyAllowBrowser` client option to `true`, since browsers are disabled by default. The released journal calls the Claude API from its back end.